An engineer preparing a vendor comparison for a literature-review tool copies Claude Opus 5.5's 59.6% on DeepResearch Bench II into a spreadsheet beside the benchmark's public leaderboard. That figure comes from Anthropic's cost-optimization measurements for Claude Platform, at `medium` effort, and it does not belong in that ranking. Anthropic's scores are not comparable with the leaderboard.

The grader differs. Claude Opus 4.6 served as judge under the benchmark's rubric protocol, while the original benchmark uses a different judge, and an Anthropic judge may favor the house style. The 59.6% is also a mean over 44 tasks that every setting answered and the judge fully graded, out of 132 in the benchmark. The engineer should move the number to a separate table and compare it with settings from the same measurement, such as Claude Sonnet 5.5 at `high` effort, which scored 57.2%.